**Can instructions, prompts and tools ship together?**

They can, in a Claude Enterprise organization. On-demand instructions, saved prompts, helper assistants, automatic actions, connections to other systems and command-line programs may all be mixed in one package, in whatever combination the team needs. In order, those parts are called skill, command, agent, hook, MCP server and CLI, and they are the six component types. The package that carries them to the organization's members is a plugin, which the Plugins API inventories and manages.